**Q: I hit my limit in Claude at work and I'm mid-project. We're on seat-based Enterprise. Can I ask for more from inside the product?**

Yes. Members of seat-based Enterprise plans see a "Request usage credits" link when they reach their included usage limit. Clicking it sends a request to your organization's Admins asking them either to move you to a Premium seat, if you currently have a Standard seat, or to enable usage credits for your account, which let you keep working beyond the included limit.

After you click, the link changes to "Request sent to admin", confirming the submission. Organization owners can turn these requests off.